Accidentally connecting a work account, such as work Gmail or Slack, to the wrong Claude account is the mistake that Claude Enterprise's connector domain restriction is built to catch. Intentional data movement is a different problem that this restriction does not address, so an organization should not treat it as a replacement for data loss prevention. The safeguard appears as the toggle "Restrict verified-domain connectors to your enterprise."